**A stream loop that waits forever for runs to close**

Code that keeps reading the stream until every workflow run has ended can wait for events that never come if the Claude Managed Agents (beta) session is removed with runs open. Runs are executions of programs the agent wrote to run other agents. Following a successful delete, their endings go unreported by any `workflow_run` event. Following a successful archive, each run ends with `{"type": "stopped"}`, but only a listing of the session's events returns its `workflow_run.status_ended` and any open phase's `workflow_run.phase_ended`.